# Decision guide: which saved setting fixes a Claude Code teammate problem

Two Claude Code agent team problems are solved by changing saved configuration. They involve different settings, so identify the symptom first.

## The resumed teammate has lost its custom instructions

This is a folder trust problem. When the teammate's subagent definition file came from a folder with no saved trust, Claude Code brings the stopped teammate back with just the team-essential tools and no custom instructions. The check applies to definitions in `.claude/agents/`, whether under the project or under an `--add-dir` directory. Having accepted the trust dialog for a parent folder is not enough.

- **Choose the dialog** if you can open the folder. Run `claude` in the folder that the debug log names and accept the trust dialog. The definition returns the next time Claude Code brings the teammate back, without a restart of the lead session.
- **Choose the file** if you prefer editing by hand. In `~/.claude.json`, set `hasTrustDialogAccepted` to `true`. Copy the `projects["<path>"]` key exactly as the debug log prints it.

## Teammates start in-process, and you expected split panes

This one can trace back to **Teammate mode**. Setting it to `in-process` through `/config` is the workaround when a command-line deny rule `cannot be handed to a teammate intact`, because an in-process teammate runs under the lead's live deny rules. `/config` stores that choice in your user settings, and later sessions that take `teammateMode` from user settings follow it.

- **Leave it** if in-process teammates suit your later sessions.
- **Change it back** if you want split panes in a later session. Set **Teammate mode** to `auto`, `tmux`, or `iterm2`, picking the one you had before.